**The docs MCP call failed. Am I stuck without Claude documentation?**

*My agent called the Claude Platform docs MCP server, got an error, and gave up, saying that web access was probably blocked anyway. What should it have done?*

It should have tried fetching the page directly. When the Claude Platform docs MCP server's tools aren't available, or a call to one of them fails, the fallback is a web fetch tool or `curl`. Docs URLs on platform.claude.com that end in `.md` return Markdown:

```bash
curl https://platform.claude.com/docs/en/about-claude/pricing.md
```

Have the agent attempt the request and see what comes back before concluding that it's blocked. The MCP server remains the recommended route whenever it works.